Who has to issue the credential? A developer at an agricultural cooperative is about to request API access for a job that writes branch codes onto claude.ai projects, and intends to ask for read-only permission now and widen it after testing.

The job uses Claude Enterprise project tags (beta), labels such as `cost_code` set to `CC-4410`, and those endpoints need an Enterprise Admin API key. The primary owner creates the key in claude.ai, in the organization that holds the projects. Widening it afterward isn't possible: a scope, meaning a permission attached to the key, can't be added to an Admin API key later. The developer's request should list every scope up front: `read:project_tags`, `write:project_tags`, and `read:analytics` if the job will get project IDs from the Analytics API.